A genealogy website holds 300,000 transcribed family letters and wants a short summary of each. The developer's current script sends them to the Claude API one at a time at full price, even though nobody needs the results before next month.

Work like this suits the Batch API, which processes large volumes of requests asynchronously. Both sides of the bill drop: input tokens are discounted by 50 percent, and so are output tokens. On Claude Opus 5.6, the standard $4 input and $20 output per million tokens become $2 and $10.

The developer also wondered about speeding up the job with fast mode, the premium option that gives up to 2.5x higher output tokens per second. That pairing is ruled out, because fast mode is not available with the Batch API. A request gets the batch discount or fast mode's speed, never both.